`keyword-discovery` belongs to Keyword Research Skills, a Claude marketplace plugin made by Automations.app. According to the listing, the skill finds keyword ideas from four sources: seed topics, customer language, first-party query exports and authorized keyword data. It is intended for use when starting research for a market or product.